Before launch, an engineer building a grant-finding tool for a nonprofit asks whether listing one cheap helper guarantees that all the reading goes to it.

With the Managed Agents `multiagent_20261001` type (beta `managed-agents-2026-04-01`), listing alone is not enough, because two other routes are on by default. Inline agents are agents that the orchestrator defines itself, and they would run on the orchestrator's model, for example `claude-fable-5-1` instead of a `claude-sonnet-5-5` worker. Workflow runs have the server execute a program, written by the orchestrator, that runs many agents and combines what they return. With either left on, work could go to agents other than the listed worker.

Setting both `subagents.inline_agents` and `workflows` to `{"type": "disabled"}` sends every delegated task to the listed worker. In the Python SDK, the orchestrator's `client.beta.agents.create` call takes this argument, where `worker` is the helper agent:

```python
multiagent={
    "type": "multiagent_20261001",
    "subagents": {
        "type": "enabled",
        "inline_agents": {"type": "disabled"},
        "predefined_agents": [{"type": "agent", "id": worker.id}],
    },
    "workflows": {"type": "disabled"},
}
```